**Changing just the advisor's model ID between requests seems harmless, since I'm not adding or removing any tools. Any catch?**

There is one. In the Messages API advisor tool (beta), the advisor model's ID lives inside the tool definition:

```json
{"type": "advisor_20260301", "name": "advisor", "model": "claude-opus-4-8"}
```

Altering that string changes your `tools` array, so a mid-conversation switch counts as an edit to `tools` even though the set of tools looks the same. That needs care when the conversation contains thinking blocks: review the advisor tool's guidance on multi-turn conversations before switching. The new advisor must also form a valid pair with your executor model, and it may return a different result variant, so handle both `advisor_result` and `advisor_redacted_result`.